# Runbook: mid-month check for members nearing their cap

Run this check in a Claude Enterprise organization to find members who will soon be blocked by their spend limit. It uses the Python SDK and an Enterprise Admin API key with `read:analytics` and `read:spend_limits`, plus `write:spend_limits` for step 4.

**Step 1. Rank members by month-to-date spend.** Query the cost endpoint of the Usage and Cost Analytics API from the first of the month:

```python
import anthropic

client = anthropic.Anthropic()

cost_rows = client.beta.organization.analytics.cost.list(
    starting_at="2026-06-01T00:00:00Z",
    actor_types=["user_actor"],
    group_by=["actor"],
    limit=1000,
)
```

You get a single row for each member, and the default order puts the highest spender first. A row identifies the member through `group.actor.user_id` and `group.actor.email_address`. Its `cost.amount` is that member's spend in minor units, such as cents, of the row's `cost.currency`.

**Step 2. Fetch caps in batches.** Take the top spenders, or everyone above a dollar threshold, and send their IDs to the Spend Limits API:

```python
effective_limits = client.beta.organization.spend_limits.effective.list(
    user_ids=["user_01AbCdEfGh", "user_01JkLmNoPq"], limit=100
)
```

Every row has `period_to_date_spend` and the cap in `amount`. A `null` cap is unlimited, and a `"0"` cap permits included usage only.

**Step 3. Compute the ratio locally.** The API cannot filter on how much of a cap is used. For each positive cap, divide `period_to_date_spend` by `amount` and flag results at or above your threshold, for example 80 percent. Count a `"0"` cap as at-limit already.

**Step 4. Act before the block.** Raise the cap with `POST /v1/organizations/spend_limits`, approve the member's pending increase request if there is one, or contact the member.